Planning a sprint, Dmitri counts five kinds of messages that describe Zoom media instead of carrying it, and he asks whether his team should budget time for all five.

The RTMS data-types reference in the partner-built Zoom plugin for Claude treats them differently. Within RTMS_MESSAGE_TYPE, the enum that numbers Zoom RTMS messages, values 23 to 27 are metadata messages sent from server to client. Type 23, META_DATA_AUDIO, is described as audio metadata. The other four are marked as reserved: 24 META_DATA_VIDEO, 25 META_DATA_SHARE, 26 META_DATA_TRANSCRIPT and 27 META_DATA_CHAT, described as reserved video, share, transcript and chat metadata. Audio is the only one of the five without the reserved label. Dmitri schedules the audio metadata handler first and records numbers 24 through 27 in the team's constants file with a note that they are reserved.